Now and then a warehouse reporting bot breaks while parsing Claude's response, because its parser expects a `stdout` field that isn't there. The bot uses the code execution tool on the Claude API, which runs Claude's commands in a sandboxed container, and it has met the tool's error shape.

An error from the tool arrives inside the tool result block. The outer block keeps its usual `type` and `tool_use_id`, while `content` holds an error type with an `error_code`:

```json
{
  "type": "bash_code_execution_tool_result",
  "tool_use_id": "srvtoolu_01VfmxgZ46TiHbmXgy928hQR",
  "content": {
    "type": "bash_code_execution_tool_result_error",
    "error_code": "unavailable"
  }
}
```

The parser should check the `type` inside `content` first. For `bash_code_execution_result` it reads `stdout`, `stderr` and `return_code`. For `bash_code_execution_tool_result_error` it reads `error_code`. In this example the code is `unavailable`, meaning the tool is temporarily unavailable.